**Q: Surely defining the same tool name twice in one Claude conversation is a duplicate error?**

It isn't. With the `inline-tools-2026-09-15` beta header on the Messages API, the result of a second `tool_definition` (a full tool definition inside a `tool_addition` block in a system message) depends on what it contains:

- **Identical content:** nothing changes, so resending on a retry is safe.
- **Different content:** the new definition replaces the earlier one from that position onward. This is the intended way to change a tool's schema or move a server tool to a newer version.

So if `db_query` gains a `limit` property, send the updated definition under the name `db_query` in a new system message. The case that does fail is reusing the name of a different type of tool, which returns a 400 with `error.details.error_code` set to `tool_name_conflict`. A supporting model, such as `claude-opus-5-6`, is required.